A backend developer keeps a billing service's token on the company's proxy and has Claude Code sessions point to it by id. Requests that use the id are refused, and he isn't sure where to begin.

On the self-hosted Agent Proxy, such an id is a secret reference to an entry in the proxy's secrets file. Check four things in order:

1. `SELF_HOSTED_AGENT_PROXY_SECRETS_FILE` is set.
2. The id is in the secrets file.
3. Its value is there and not empty.
4. The host is in the entry's `allowed_hosts`.

After changing the secrets file or a setting, restart the proxy. The exception is a new `file:` value, which takes effect without a restart.